**Q: There must be a state file somewhere that tracks which matter is currently selected in regulatory-legal, right? I can't find it.**

No such file exists. The matter-workspace skill in the regulatory-legal plugin of claude-for-legal treats one line as the single source of truth: the `Active matter:` line under `## Matter workspaces` in the practice-level CLAUDE.md, which is the practice profile. The `switch` subcommand edits that line to name the chosen matter's slug, its short name. The `none` subcommand, which detaches from any active matter, sets the line's value to `none — practice-level context only`. To see what is selected, read that line in this file:

```
~/.claude/plugins/config/claude-for-legal/regulatory-legal/CLAUDE.md
```